Three older services at a property-management company give Claude a fixed reasoning allowance and tools for leases, repair tickets and rent ledgers. The team wants to know which of them can be made to reason over each lookup before the next one.

These services use manual extended thinking on the Claude API, `thinking: {"type": "enabled", "budget_tokens": N}`. In that mode, interleaved thinking (thinking between tool calls) requires the beta header `interleaved-thinking-2025-05-14`. Four models work with it:

| Model | Note |
| --- | --- |
| Claude Haiku 4.5 | Manual extended thinking only |
| Claude Opus 4.5 | Model deprecated on Anthropic-operated platforms |
| Claude Sonnet 4.5 | Model retired, except on Amazon Bedrock (`bedrock-runtime`) |
| Claude Sonnet 4.6 | Header deprecated |

A service on Claude Sonnet 4.6 has another route, because that model also supports adaptive thinking, `thinking: {"type": "adaptive"}`, which interleaves automatically. Manual extended thinking returns a 400 error on Claude 4.7 and later models.